**`RTMS_EVENTS`**

`RTMS_EVENTS` is a constant array that the RTMS AI integration examples of the Zoom plugin (anthropics/knowledge-work-plugins) define near the top of each script. It lists three webhook event names, one each for meetings, webinars and Video SDK sessions. The handler registered with `rtms.onWebhookEvent` checks the incoming `event` against the array and returns at once when there is no match.

```javascript
const RTMS_EVENTS = ["meeting.rtms_started", "webinar.rtms_started", "session.rtms_started"];

rtms.onWebhookEvent(({ event, payload }) => {
  if (!RTMS_EVENTS.includes(event)) return;
  // ...
});
```